Fatima manages computing for a physics lab, and the researchers are complaining that the servers they reached over SSH in the Claude Science desktop app aren't connected now that they work in Claude.

SSH hosts from the closed desktop app have to be connected again in Claude, one server or cluster at a time. Fatima has two options for each. The recommended one is remote control. The other is connecting over SSH from the Claude desktop app, using the existing key. The choice affects isolation: with remote control, code runs in a sandbox by default, but over SSH, shell commands run without a sandbox. Before she tells researchers to reuse their SSH keys in the Claude desktop app, Fatima should make sure they know their shell commands won't be sandboxed that way.